**Routes must match on every install of an MCP tunnel**

Routes are configuration that each install of a Claude Enterprise MCP tunnel holds, an install being one deployment of the tunnel stack on a cluster or host. When a tunnel has several installs, all of them need the same routes. The reason lies in how requests are delivered: any tunnel client that is connected can receive a request, so with two installs it can arrive at either one.